The `steward:` block in a repository's `.claude/skills/steward/SKILL.md` file lists the bots whose github.com pull requests Claude Code's PR Steward works on. If PR Steward comments `PR Steward can't read this repository's settings for bots`, fix the block as the comment says, then check these rules:

- Each bot is written in the form `bot:renovate`.
- The `bot_authors` list has at most 20 bots and omits `bot:claude`.
- The block has no key other than `bot_authors`, `max_usd_per_pr`, and `allow_auto_merge`.